# Questions and answers: what David Boyle and Michael Kill said about Claude and the electronic music report

David Boyle founded Audience Strategies, and Michael Kill is CEO of the Night Time Industries Association (NTIA). Their organizations partner on the annual "State of Electronic Music" report, and both men are quoted in Anthropic's case study of how Audience Strategies uses Claude Enterprise.

**How did Boyle describe working with Claude?**
He said it "feels smarter in ways that matter to our work—researching, thinking, making decisions, and understanding the world." He also said, "With Claude, I rarely need to explain anything. It just works."

**Did Claude contribute an idea to the research?**
Boyle credited it with helping to uncover a therapeutic dimension of electronic music that had not been explored before. Claude tied remarks about neurodiverse communities being drawn to the music to discussions of sound system experiences. New research initiatives followed, looking at how specific BPM (beats per minute) ranges may create supportive environments for neurodiverse individuals.

**What did the NTIA make of the report?**
Kill said it "now truly represents the full spectrum of the electronic music ecosystem." In his view, that wider representation gives it additional credibility with policymakers.

**What did Audience Strategies expect next?**
The team looked forward to using material from earlier editions to analyze how the industry changes over time. It expected Claude to help identify gaps in its research proactively and to suggest perspectives that were missing.

**How did Boyle see the role of human researchers?**
He called the approach "not replacing human expertise but amplifying it." He also said, "Industries and communities that historically lacked resources for professional research can now tell their stories with unprecedented depth and authority."